**Adding a turn to a stored conversation**

After the Claude Messages API has stored a conversation under a response `id`, the next turn needs two things: the messages written since that response, and a pointer back to it. The pointer is `previous_message_id`, set to the previous response's `id`. A call built this way is the continue request of a message thread (beta, header `message-threads-2026-08-12`), and its field reads `"thread": {"type": "continue", "previous_message_id": "<previous response id>"}`.